`data` and `next_page` are the two top-level fields in the response of Get Connector Usage (`GET /v1/organizations/analytics/connectors`), an analytics endpoint for organizations on a Claude Enterprise plan. `data` is an array of per-connector activity rows, each of type `AnalyticsConnectorActivity`. `next_page` is an opaque cursor for the next page of results, and it is null when there are no more results.